**Two agents, two budgets, at a furniture manufacturer**

One agent at a furniture maker uses a Claude Sonnet model for complex production scheduling. Another uses a Claude Haiku model to reconcile parts lists. Both could be smarter, and the operations developer is tempted to move each to a larger model.

The Claude advisor tool (beta) offers another route: keep the working model, called the executor, and add a stronger advisor model that it consults for strategy.

- **Sonnet executor on complex tasks:** an Opus advisor keeps total cost similar or lower, and Claude Fable 5.2 as advisor gives the greatest quality lift.
- **Haiku executor:** an Opus or Fable advisor raises intelligence. It costs more than Haiku alone and less than switching the executor to a larger model.

Results vary by task, so the developer should evaluate both agents on real jobs. Requests need the header `advisor-tool-2026-03-01`.